**Frontify plugin for Claude: uploading, sorting and review**

The Frontify plugin for Claude handles the management of brand content as well as search. Its listing in the Claude marketplace says that users can upload files, sort them into folders or collections, and apply metadata. The listing adds that users can route assets straight through review workflows. These actions sit alongside the plugin's access to brand guidelines, assets and creative templates stored in Frontify.